**Q: My PreModelSwitch hook matches `claude-opus-4-6` and always exits 2. It just blocked a switch to a custom model on our LLM gateway. Why?**

Claude Code couldn't resolve that model. PreModelSwitch matchers (Claude Code v2.1.251 or later) are compared against the target model's canonical name. When Claude Code can't determine one, as with a custom model ID that only your LLM gateway knows, it runs every PreModelSwitch hook regardless of matcher. Your hook ran and exited with code 2 unconditionally, which refused the switch.

A hook that blocks shouldn't rely on the matcher alone. Have it read `to_model` from its JSON input, which is the model ID the switch changes to, and exit 2 only when that value is one you want to refuse.